`max_tokens`, `max_completion_tokens`, `stream`, `stream_options` and `parallel_tool_calls` are request fields that the Claude API's OpenAI SDK compatibility layer fully supports. The `model` field takes a Claude model name, such as `claude-opus-5-6`. For `stop`, all non-whitespace stop sequences work. The `n` field is restricted: it must be exactly 1, and any other value returns a 400 error.